The vendor-ai-review skill in Anthropic's ai-governance-legal plugin (anthropics/claude-for-legal) checks `## Matter workspaces` in the practice-level CLAUDE.md. When workspaces are disabled, the default for in-house users, it uses practice-level context. When they are enabled and no matter is active, the user is asked to say `practice-level` or run:

```
/ai-governance-legal:matter-workspace switch <slug>
```

With an active matter, Claude is told to load its `matter.md`, never to read another matter's files unless `Cross-matter context` is `on`, and to write outputs here:

```
~/.claude/plugins/config/claude-for-legal/ai-governance-legal/matters/<matter-slug>/
```